An engineering lead at a sporting goods retailer is writing a short onboarding note for two new hires. The team uses Claude Code, and the new engineers will be adding fraud detection to the company's web store. He wants the note to say exactly what they can type once the team's plugin is in place, and whether there is a long list to memorize.

The plugin is Riskified Beacon Integration, a set of Riskified developer tools for Claude Code. The "What's included" part of its Claude marketplace listing shows a single item, labeled as a command:

```
/beacon-integrate
```

His note therefore needs only that one name. For context, he adds the purpose that the listing gives for the plugin: automating the integration of beacon fraud detection into merchant storefronts.